**Describing realistic, structured tool arguments to Claude**

A calendar event needs a title and two date-times, and may also have a list of attendee emails and a repeat rule (daily, weekly or monthly, with a count of at least 1). The Claude API accepts this kind of structure, with optional properties simply left out of `required`, through a tool's `input_schema`. This Python definition of `create_calendar_event` shows it:

```python
tool = {
    "name": "create_calendar_event",
    "description": "Create a calendar event with attendees and optional recurrence.",
    "input_schema": {
        "type": "object",
        "properties": {
            "title": {"type": "string"},
            "start": {"type": "string", "format": "date-time"},
            "end": {"type": "string", "format": "date-time"},
            "attendees": {
                "type": "array",
                "items": {"type": "string", "format": "email"},
            },
            "recurrence": {
                "type": "object",
                "properties": {
                    "frequency": {"enum": ["daily", "weekly", "monthly"]},
                    "count": {"type": "integer", "minimum": 1},
                },
            },
        },
        "required": ["title", "start", "end"],
    },
}
```